Argo CD, or any similar tool that manages a Kubernetes deployment of self-hosted Claude Managed Agents, can interfere with a rollback to an earlier release. Its automated sync can undo your changes and restart what you stop. Turn automated sync off before redeploying, and leave it off until two conditions hold: everything runs again, and the tool's source matches what you deployed.